Why would a string that was acceptable yesterday fail static analysis today? The team behind a coffee-subscription app asks this after installing Ruby SDK v2 (Claude API version 2026-10-21). Sorbet, their type checker, rejects `.new(type: "text")` where they build text blocks for Claude Managed Agents (beta).

The affected `type` fields are now a `Symbol`. The `Type::OrSymbol` alias, which also allowed a `String`, was removed together with the one-value enum modules, and so was `Type::TaggedSymbol`. Two fixes work: pass `:text`, or omit the keyword and rely on its default.

```ruby
Anthropic::Beta::Sessions::BetaManagedAgentsTextBlock.new(text: "Hello Claude!")
```

Their own signatures that mention either alias need updating as well. Projects that use RBS signatures meet a parallel change: each affected class has lost its `type_` alias, and the field is typed as the literal, such as `:text`.